# Glossary for troubleshooting MCP tunnels in Claude Enterprise

**Setup component.** The part of a tunnel install that logs `init failed`, followed by the cause, when it fails. On Helm with the default install name, read its log like this:

```bash
kubectl -n mcp-tunnel logs job/mcp-tunnel-setup
```

When a status such as 401 comes after `registering certificate`, the status selects the fix. Correct the cause and run setup again, unless that error has a different next step.

**Setup token.** The credential that setup needs, valid for one tunnel. Supplying a connect token or a Developer API key produces a 401, as does a setup token that is no longer valid. Another stored API key yields 403 `Permission denied`, which also appears when the plan or compliance configuration rules out tunnels. A token from a different tunnel yields 404 `Tunnel not found` despite a correct tunnel ID. Run setup with a new token for these and for `it has no credential`.

**Connect token.** A separate tunnel credential, which expires. Creating connect tokens and setup tokens depends on the organization allowing new API keys. Where it doesn't, Owners see **Creating tunnel tokens is turned off for this organization**. Issued tokens work until expiry, so ask the Anthropic account team how to allow new keys before a connect token runs out.

**Research preview tunnel.** A tunnel whose page lacks a **Connect tokens** section is one. Follow "Upgrading from research preview". The same procedure, with a new `values.yaml`, resolves `this release runs chart 2.x, and this is chart 3.x` when you want chart 3 (`tunnel` in the chart address).

**Token endpoint.** A Tunnel OAuth configuration field that accepts a URL only under `tunnel.anthropic.com` or on the origin of **Authorization endpoint**.